**Q: Does the Zoom Meeting SDK tell my virtual camera what resolution suits the connection? I assumed it gives some hint based on the network.**

Your assumption holds. In the `IZoomSDKVideoSource` interface, which is the SDK's virtual camera, the `onPropertyChange` callback delivers a resolution and frame rate that the SDK suggests based on the network. They arrive in the `suggest_cap` argument, a `VideoSourceCapability`, and you read them as `suggest_cap.width`, `suggest_cap.height` and `suggest_cap.frame`. The Windows example in the Zoom plugin of anthropics/knowledge-work-plugins simply prints them:

```cpp
void onPropertyChange(IList<VideoSourceCapability>* support_cap_list,
                      VideoSourceCapability suggest_cap) override {
    // SDK suggests resolution/framerate based on network
    std::cout << "Suggested: " << suggest_cap.width << "x" 
              << suggest_cap.height << " @ " << suggest_cap.frame << "fps" << std::endl;
}
```